# How to Connect the MCP Inspector to a Local Python MCP Server

These steps start the MCP Inspector, the tool for testing an MCP server's tools by hand, against a server written with the MCP Python SDK.

**1. Check Node.js.** The Inspector has no separate install step. The `npx` command, which ships with Node.js, downloads it and starts it in one step. A recent version of Node.js is required, and the Inspector's documentation lists which one.

**2. Open the right environment.** Work in the virtual environment where you installed the MCP Python SDK.

**3. Give the Inspector your server's start command.** The Inspector launches the server itself and communicates with it over MCP, just as Claude Code does. For a Python server, the start command is `python` plus the path to the server's file:

```bash
npx @modelcontextprotocol/inspector python path/to/server.py
```

**4. Pass environment variables with `-e`.** A variable set in your terminal does not reach the server, because the Inspector doesn't hand it on. If the server reads an API key from `ROOMS_API_KEY`, append it to the end of the `npx` command:

```bash
npx @modelcontextprotocol/inspector python path/to/server.py -e ROOMS_API_KEY=YOUR_KEY
```

Any other variable the server reads, such as the URL of a test API, is supplied with `-e` too.

**5. Look at the tools.** By default the Inspector opens in a web browser. Its Tools tab shows the server's list of tools and the result of each call you make.

To stay in the terminal, put `--cli` right after `inspector`. The command-line mode has the same abilities, handles one request at a time, and prints the tool list and the results.